A developer who wants to call Claude in Amazon Bedrock has two names to get right. The first is the model ID, which on this platform begins with `anthropic.`. The second is the SDK client used to reach the service, and that client is `AnthropicBedrockMantle`. Anthropic describes its setup for each SDK language.